A gardening coach app is moving from Claude Haiku 4.5 to Claude Haiku 5.5, and its developer wants to predict how reasoning from past exchanges will affect the bill and the available space.

The answer turns on what each model does with thinking blocks from earlier turns when they're sent back to the Claude API. Claude Haiku 4.5 keeps only the turn in progress and strips the rest, so earlier-turn thinking takes up none of the context window and isn't billed. Claude Haiku 5.5 keeps thinking from all earlier turns by default, so the same blocks occupy the window and are charged as input.

One thing stays constant through the migration: on neither kind of model does thinking from earlier turns count toward `max_tokens`.